Agent webhooks in Claude Managed Agents (beta) are `agent.created`, `agent.updated`, `agent.archived` and `agent.deleted`. They track the lifecycle of the agent resources in your workspace and are distinct from the agent events delivered on a session's event stream. `agent.updated` fires when a new version of the agent is published; updates that do not create a new version do not trigger it.